**Q: New here. After I call the archive endpoint for a workspace, what comes back? Just an empty success response?**

You get the workspace itself back. A successful call to Archive Workspace (`POST /v1/organizations/workspaces/{workspace_id}/archive`) in the Claude API's beta organization API returns HTTP 200 with a `BetaWorkspace` object, the JSON description of the workspace. Its `type` is `"workspace"`, its `id` is the workspace ID, and `archived_at` carries a timestamp. Here is an excerpt showing those three fields, with the rest left out:

```json
{
  "id": "wrkspc_01AbCdEfGhJkLmNpQrStUvWx",
  "archived_at": "2024-11-01T23:59:27.427722Z",
  "type": "workspace"
}
```